Archiving a credential frees its key for reuse in a Claude Managed Agents (beta) vault. The key is the credential's `mcp_server_url` or its `secret_name`. To put a new credential on the same key, first retire the old one:

```
POST /v1/vaults/{id}/credentials/{cred_id}/archive
```

The call purges the old secret payload and releases the key, and a replacement credential can then be created with that `mcp_server_url` or `secret_name`.